**Q: Already updated Claude Code past v2.1.301. Still seeing `>0q` on start and `>4m` on exit. Next step?**

Check which VTE library your terminal is built on, since terminals using VTE older than 0.53 are the ones that print these ends of Claude Code's control sequences. From the terminal's shell, run:

```bash
echo $VTE_VERSION
```

On a VTE-based terminal, a number below `5300` means the library is older than 0.53. Update the terminal, or replace it with another one, so that you have VTE 0.53 or later. If that isn't your situation, move on to Claude Code's general help options, beginning with `/doctor` for a setup checkup.